**Troubleshooting the Claude Code extension for VS Code (versions 2.1.305 and 2.1.307)**

**Voice dictation ended before I finished.**
Dictation stops by itself in two cases: 15 seconds pass with no recognized speech, or the 2-minute limit is reached. Claude Code 2.1.307 (October 21, 2026) added a notice on the microphone button for this situation. It gives the reason for the stop and says that the text dictated so far is kept.

**I see a "still open somewhere else" notice after the extension restarted.**
The cause may be a Claude process left over from the restart. Version 2.1.307 widened the notice to cover that case as well. Such a process usually ends on its own within about 10 minutes.

**The extension needs to trust an additional certificate file.**
Version 2.1.307 made the extension's own requests trust the file named by `NODE_EXTRA_CA_CERTS`, whether that name is given in the environment or in user settings. The same release changed both the extension's own requests and voice dictation to filter their trusted certificates the way the Claude Code CLI does.

**I want to act on usage warnings.**
Claude Code 2.1.305 (October 20, 2026) rewrote each `/usage` warning as a one-line fix that names its source, with the `f` key applying the fixes. The same fixes appear in VS Code and in `/doctor`.